**Worked example: sizing a large PDF request to Claude**

A developer wants Claude to compare several reports totaling 350 PDF pages in one Claude API request. Three checks apply before sending: item count, request size and price.

**Item count.** One request can hold as many as 600 images or PDF pages. On models whose context window is 200k tokens, the ceiling is 100. The 350 pages are therefore over the limit for a 200k-token model and within the 600 allowed otherwise.

**Request size.** Passing the page check does not settle the matter. When a request carries many images or large documents, it might hit the API's request size limits before it reaches the token limit, so the developer checks size separately from tokens.

**Price.** The developer runs the request through the token counting API, which estimates tokens ahead of sending. Suppose the estimate is 300,000 tokens. Long-context requests are charged at standard pricing, with one exception: on Claude Haiku 5.5, a prompt longer than 100,000 tokens costs more. At 300,000 tokens this prompt is past that threshold, so the higher cost would apply on Claude Haiku 5.5.

| Check | Rule | This request |
|---|---|---|
| Images or PDF pages | Up to 600 (100 on 200k-window models) | 350 |
| Claude Haiku 5.5 price threshold | Over 100,000 prompt tokens | About 300,000 |

After the call, the developer reads the `usage` field, which every response includes, to see what the request actually consumed.